**Matching geographies between a lead agent and its listed agents**

All the same or none at all: that is how geography pins work for a Claude Managed Agents (beta) lead and the saved agents it lists for delegation or workflows. Pinning the lead while leaving one listed agent unpinned, or pinning two different geographies, produces a 400 validation error. The error can appear on saving the agent, or on creating a session whose configuration override changes a pin. The field to compare is `inference_geo` in each definition's `model`, across `subagents.predefined_agents` and `workflows.predefined_agents` (type `multiagent_20261001`, not on Amazon Bedrock).